# Troubleshooting: two MCP problems on Claude Code self-hosted runners

These entries apply to Claude Code self-hosted environments (public beta, Team and Enterprise plans), where runners in your network host cloud sessions.

## Connectors stopped working after an allowlist rollout

**Cause.** Claude Code enforces the `allowedMcpServers` and `deniedMcpServers` policy settings on every kind of server: those seeded from the runner host, those added by users, and the claude.ai connectors (GitHub, Slack, Linear and others) that Anthropic delivers. The settings can keep a connector out on purpose, and an allowlist deployed for other servers blocks delivered connectors as a side effect.

**Fix.** For a URL-based allowlist, add entries matching these Anthropic proxy paths:

```text
https://api.anthropic.com/v2/ccr-sessions/*
https://api.anthropic.com/v1/code/sessions/*
https://api.anthropic.com/v1/code/mcp/*
```

## A waiting session was terminated and its turn's work was lost

**Cause.** A session normally counts as idle once its turn ends or while its turn waits on its user. Some states don't count, including these:

- The turn waits on an MCP server's `elicitation/create` request.
- The turn waits on an approval that a non-MCP tool requests while that tool runs.
- The turn has ended and the session isn't waiting on its user, yet a background task keeps running.

The first two states can keep a session on the runner even after it reaches `--kill-session-after-min`, the backstop for runaway sessions. On runners on v2.1.260 or later, reaching that limit opens a grace window of 15 minutes by default. The runner terminates any session still present when the window closes, and a running turn's work is lost.

**Check.** Find out whether the turn was waiting on an `elicitation/create` request or on a non-MCP tool's mid-run approval, and confirm that `--kill-session-after-min` is set above your longest expected session.